Kwame contributes to the Model Context Protocol (MCP) and has opinions about what the community should stand for. He suspects that comments on draft documents change nothing and is deciding whether to bother writing one.

The MCP Governance Working Group, which stewards MCP's governance processes and values, has made community comment part of how it measures success. One of its six-month success criteria, dated by 2027 Q2 on the assumption of charter approval in November 2026, is that the values doc lands in `docs/community/` with at least 3 substantive community comments received on the draft beforehand. A considered comment from Kwame counts toward that threshold. A second six-month criterion covers the decision-recording convention, which defines what is decided, who ratifies it and where it is recorded: the convention must be adopted and applied to at least 3 recorded meetings.